On a Linux host at a community theater, a volunteer's Docker Compose install went wrong partway through. The goal was to let staff query a ticket-sales MCP server from Claude. He wonders whether setup is a one-shot step or whether he can repeat it.

He can repeat it. For an MCP tunnel in Claude Enterprise, running setup again is one of the setup repairs, alongside revoking an unused certificate authority (CA).

Two things deserve a check first. The setup component of the tunnel stack adds its CA with a setup token, which works for one tunnel and lasts 1 or 7 days, so an Owner or Primary Owner may have to create a fresh one in claude.ai. A tunnel also holds at most 2 unrevoked CAs, and setup can fail at that limit. After setup, an Owner revokes the setup token, because a running install doesn't need it.